"The logs say we're authenticated, so why not cut the old path today?" a team lead at a boat-parts distributor asks. The developer of the parts-lookup server, which Claude Enterprise reaches through an MCP tunnel on Helm, has a reason to wait.

A tunnel client, the component that connects to Anthropic, goes there directly when it lacks the forward proxy's address. It still passes the `relay authenticated` log check, then loses its connection once the egress policy closes the direct route. The `doctor` command shows the route. After the rollout ends and no old pod remains, run it on every pod:

```bash
kubectl -n mcp-tunnel exec <pod> -c tunnel-client -- \
  /tunnel-client doctor --config /etc/tunnel-client/config/tunnel-client-config.yaml
```

It passes when both `relay.anthropic.com` hostnames have a `path` line naming the forward proxy and an `auth` line starting with `OK`. The `path` lines start with `SKIP`, which is expected. Use another install name in place of `mcp-tunnel` if there is one.